# Rollout plan: building roles first in a Claude Enterprise organization

This plan covers an organization on a Claude Enterprise plan that is adopting role-based permissions and wants to delegate two administrative jobs.

**Sequence.** Custom roles come first, ahead of enabling features and ahead of migrating members to the "Custom" role. With the roles already defined, they can enforce access as soon as features are switched on.

**Building each role.** Under Organization settings > Roles, "Add role" starts a new one. After naming it, the administrator works through four tabs: Capabilities for features, Permissions for admin access, Connectors for connector access, and Models for model access and the role's default model. "Save" finishes the role.

**Role 1: Finance Audit.** These members need to see billing settings but not change them, so Billing is set to "Can view." They will see the pages and settings that a Billing manager sees, except that every control is disabled or read-only. The same level is suited to compliance reviewers and security teams.

**Role 2: IT Administration.** These members will maintain groups and roles, so Identity & Access is set to "Can manage." Membership stays limited to trusted security and IT administrators, because the permission lets its holders edit their own role definition and so expand their own access. It does not cover everything in the rollout: changing member roles requires User Management set to Manage, and enabling features for the organization requires the Owner role.

**Verification.** Admin permissions are checked after members have been migrated to "Custom."